**`pricing.models`: units, defaults and quoting**

`pricing.models` is a file-only map from model ID to `input` and `output` prices, expressed in US dollars per million tokens. A self-hosted Claude Managed Agents server uses it when computing a session's cost for session budgets. The defaults are Anthropic's list prices as of the server's release, and any model left out of the map keeps them. Each price in the settings file needs quotes:

```yaml
pricing:
  models:
    acme-sonnet:
      input: "3"
      output: "15"
```